The wait tool, which a Claude Messages API request declares in `tools` when it uses async tools, goes by one fixed name: `wait`. A custom tool with that name can't be listed beside it, because the pair triggers the 400 error `Tool names must be unique`. Since the wait tool's name never changes, the custom tool gets the new name, and its earlier calls in `messages` are renamed to match.